**We're moving an application off SQL and I'm not sure how to lay out the data in MongoDB. Does the MongoDB Atlas (Managed MCP) plugin for Claude help with that?**

It does, through the `mongodb-schema-design` skill, which covers MongoDB schema design patterns and anti-patterns. Migrating from SQL is one of four uses named in the skill's description. The other three are designing data models, reviewing schemas, and troubleshooting performance issues caused by schema problems. So the same skill applies while you plan the new model, when you want an existing schema reviewed, and later if slowness traces back to the schema. The MongoDB Atlas (Managed MCP) plugin connects only to MongoDB Atlas clusters.